A 400 error from Amazon Bedrock can appear when an application on the latest Anthropic SDK calls a Claude model numbered 4.6 or lower on the `bedrock-runtime` endpoint, for example `global.anthropic.claude-opus-4-6-v1`. One possible cause is the API version on the request. Those models lack Bedrock support for the version that the newest SDK sends unless told otherwise, which is `2026-10-21`.